**Tallying batch results for a nightly report**

*We run Claude prompts through the Message Batches API from a .NET app, and I'd like a count per outcome. How many buckets do I need, and how do I test for each?*

Four buckets: succeeded, errored, canceled and expired. Every item that `ResultsStreaming` yields in the Anthropic C# SDK lands in one of them, and `item.Result` has a matching check for each, named `TryPickSucceeded`, `TryPickErrored`, `TryPickCanceled` and `TryPickExpired`.

```csharp
int succeeded = 0, errored = 0, canceled = 0, expired = 0;

await foreach (var item in client.Messages.Batches.ResultsStreaming(batch.ID))
{
    if (item.Result.TryPickSucceeded(out _)) succeeded++;
    else if (item.Result.TryPickErrored(out _)) errored++;
    else if (item.Result.TryPickCanceled(out _)) canceled++;
    else if (item.Result.TryPickExpired(out _)) expired++;
}
```